**Q: Surely Claude's fast mode is a smaller or distilled model under the hood? I don't want to trade reasoning quality for throughput.**

It isn't a smaller model. Fast mode on Claude Platform runs the same model you requested, using a faster inference configuration. A Messages API request for `claude-opus-5-5` with `speed: "fast"` is still served by Claude Opus 5.5, and its intelligence and capabilities are the same as at standard speed.

Two things do differ. Output tokens per second go up, by as much as 2.5x compared with standard speed, and the request is billed at premium pricing. So the trade you are weighing is cost against generation speed, with the model's abilities held constant. Fast mode works only on supported models, so check that yours is one of them on your platform.